**Questions and answers on Claude Code mod types**

Mods are Claude Code plugins that hook engine events as functions `($, e, next)`. A mod that adds a noun, a member of `$` like `$.telemetry`, describes it in a noun contract at `types/index.d.ts`.

*Can a mod declare its noun in several files?*
No. The contract is the one declaration of the noun that the mod makes. An engine that has the noun as well keeps a declaration of its own in `claude-code.d.ts`.

*Which declaration types the event in a test?*
Consider a test that answers another mod's noun just as it would answer the engine:

```ts
on('telemetry.log', ($, e) => ({ value: undefined }))
```

The hook runs above the method of the provider, the inline plugin that adds the noun for the test. Here `e` takes the engine's event type, because `claude-code.d.ts` declares one for `telemetry.log`. The contract supplies the type only where that file declares no such event.

*What keeps the owning mod in line with its contract?*
Its hooks take their types from its own types folder, as in `import type { Telemetry } from '../types'`. Whatever its `engine.create` hook returns is checked against `EngineInterface['telemetry']` (or the matching entry for another noun), so the implementation and what callers read cannot drift apart.

*Are these mods in the anthropics/claude-code marketplace?*
They are not listed in it. According to the README in the repository's `mods/` folder, the copies that count are those already inside a user's Claude Code.